A DevOps lead, Svetlana, has been asked to stand up a company-only catalog of Model Context Protocol (MCP) servers by the end of the month. Her shortcut is to clone the modelcontextprotocol/registry repository, deploy it on the firm's cluster, and treat it as a supported product. That plan rests on a promise nobody has made. The codebase supports only the official hosted MCP Registry instance and is not intended for external deployments. The MCP Registry Working Group also makes no commitment to deliver an enterprise-ready or reusable registry implementation. The piece that does apply to her project is the Registry API Specification, an OpenAPI spec defining how any registry, official or private, exposes server metadata. Svetlana can build her private catalog to follow that spec.